Two cost factors move upward together in one migration to Claude Sonnet 5.6: each token is priced higher, and identical text becomes about 30 percent more tokens. Code changes come with it, since Claude Sonnet 5.6 keeps thinking on for every Messages API request, asked for or not, and rejects forced tool use, prefilled assistant turns, sampling parameters, and thinking budgets with errors. This is the picture for projects that start from Claude Haiku 4.5, whose model ID is `claude-haiku-4-5`.